**Q: If we hook Google up to Claude Tag, what can it actually read, and whose login is it using?**

Once Google Drive, Google Calendar, and Gmail are connected to Claude Tag, Claude can read documents, spreadsheets, calendar events, and email. That ability applies in any channel where the connector is on.

The login is Claude's own. Claude connects to Google with its own credential, not with the credential of the person who asks. An admin creates that credential when adding the connector, either by signing in with a Google account or by supplying a GCP service-account key.